**`disableBundledSkills` and `/doctor`**

`disableBundledSkills`, set to `true` in Claude Code's settings, removes bundled skills and bundled workflows, but it doesn't take `/doctor` away from the user. That command stays typable, in the same way that built-in commands such as `/init` do. Hiding `/doctor` is done separately, by setting `DISABLE_DOCTOR_COMMAND`.

```json
{
  "disableBundledSkills": true
}
```